# Memo to a team lead: a Safety Notice is not your alarm clock

Your plan is to start on a Safety Case once Anthropic sends a reminder about it. I recommend against that, for the reasons below.

A Safety Case lists messages that Anthropic flagged and needs your team's response. The Safety Cases API, a beta part of the Compliance API, lets our own tools find each one. Those tools should check it regularly so that we can respond promptly. A reminder isn't guaranteed: an open Safety Case that has no file in our Case bucket (the bucket in our cloud account where Anthropic can write Safety Case files) receives no automatic reminder.

The clock runs from the Safety Case's `created_at`. If Anthropic gets no valid response within 7 calendar days of that time, `status.type` becomes `closed` and `status.reason.type` is `window_ended`. The outcome we want is `responded`, meaning that Anthropic has our response. A third reason, `ended_by_anthropic`, appears when Anthropic ends the Safety Case before the 7 days are up.

Safety Notices, the messages that Anthropic sends about our Safety Cases or our organization, still deserve attention when they arrive. Route them by `kind.type`:

- With `response_requested`, Anthropic is asking us to respond, and the answer is a response to the Safety Case itself.
- With `question`, the answer goes through our Anthropic account team.

Look at `respond_by` on each notice. It holds the deadline, such as `2026-11-30T18:42:07Z`, or `null` if there is none. Read `message` too. In a sample `response_requested` notice, it reports that Anthropic found no valid response to the Case in `case_ids` and asks for a response file before `respond_by`. It adds that a team that wrote a valid response file in the last hour can ignore the notice.